When each squad has to ask the design-system team whether its work is on-system, that team becomes a bottleneck. Claude Cowork offers a way around it: give every squad an identical review for each pull request, using the same tokens, component map, severity scale and exception list. Those standards travel inside a custom skill such as `/drift-review`, which its creator can share with teammates.